Visible does not mean usable for a retired MCP tunnel on Claude Platform (a research preview for routing traffic to private MCP servers, which needs an access request). A developer may notice last quarter's tunnel in the Claude Console and hope to put it back to work. That is not possible: the tunnel ceased taking connections at archive time, and the archive cannot be reversed. Its row appears simply because archived tunnels stay in view when the list is filtered by **Archived** or **All**.